A Claude API request that gets refused goes no further unless the developer has opted in to a fallback. After opting in, a policy decline leads the API itself to run the identical request on another model, without a second call from the application. This is the recommended default for `claude-fable-5-2` (Claude Fable 5.2) code. The opt-in is the beta server-side `fallbacks` parameter. It cannot be used in the Batches API or on Microsoft Foundry, Vertex AI and Amazon Bedrock, and Claude Platform on AWS is not listed as supporting it.